**Timeline: one NPRM in the regulatory-legal comment tracker**

The regulatory-legal plugin in Anthropic's claude-for-legal repository uses its `comments` skill to follow an NPRM (notice of proposed rulemaking) through its comment window. The schedule exists because of a specific risk: filing or not filing is an attorney's call, but a deadline can pass with no decision logged at all.

**First detection.** The plugin's reg-feed-watcher skill populates the new NPRM. The comment decision owner then receives a Slack direct message, on two conditions: the Slack MCP is configured, and `owner_slack` is set.

**14 days before the deadline.** A reminder goes out if the decision is still "undecided."

**Deadline minus 5 business days.** This date matters when a decision has been logged as "filing". On logging that outcome, the skill prompts for a filing deadline reminder set at this point, which leaves room for internal review.

**3 days before the deadline.** If the item remains undecided, a second reminder follows with elevated urgency.

**After a decision is filed.** The tracker's job is done. The `comments` skill does not monitor post-comment activity, and the way to keep following the rulemaking is `/regulatory-legal:reg-feed-watcher`.

Two activities along this timeline belong to an attorney and not to the skill. Making the filing decision is one, since the skill only tracks it. Drafting the comment letter is the other, which the skill treats as a separate attorney task.